Ten minutes ago, the developer of a pharmacy inventory assistant saved a different workspace for customer traffic. He now wants to tidy up the old one and asks what remains.

The product uses Linked billing, the Claude API beta that charges customers' own Claude organizations. The setting he changed is the app's default workspace, where requests with customers' own access tokens run. Once the change has had a few minutes to reach `auth.claude.com`, two groups need attention in this order:

1. Customers with a refresh token: refresh their OAuth tokens.
2. Customers without one: have each approve again with the same scope, using the existing user profile and without unlinking.

Archiving the earlier workspace comes last, and only if it is no longer needed. Doing it sooner revokes the OAuth tokens that run there, and that can't be undone.